**What counts as a good enough reason to deprecate something in MCP? Does it need a replacement first?**

A replacement is only one of four grounds. A feature of the Model Context Protocol (MCP) specification may be proposed for deprecation when:

- another feature that covers the same use cases has superseded it,
- it presents a security, privacy, or interoperability risk that cannot be mitigated in place,
- ecosystem telemetry or SDK maintainer consensus indicates negligible adoption relative to its maintenance cost, or
- the Core Maintainers deem deprecation appropriate for any other reason.

The qualifiers matter. A risk qualifies under the second ground only if in-place mitigation is impossible, and low adoption is weighed against maintenance cost. The Specification Enhancement Proposal (SEP) that proposes the deprecation must state its rationale against these criteria.